**Q: If I'm no longer approving each edit Claude Code makes, what is my job, and what does the team gain?**

According to Anthropic's AI-native SDLC playbook (August 21, 2026), auto-accept mode, in which Claude applies changes from an approved plan without a per-edit prompt, changes what the engineer looks at. You move away from watching the agent make edits and reviewing its actions, and toward reviewing artifacts after longer autonomous sessions.

The playbook names two further effects. Used with worktrees, the mode enables parallelism across individuals and the team. It is also described as fundamental to running the software development lifecycle autonomously and closing the loop in Stage 6 (Maintenance).